**Q: Runner version is fine, `python3` works, and Claude Tag still skips Slack replies. I figured our settings files couldn't affect a hook we didn't write. Wrong?**

They can. On a Claude Code self-hosted runner, the Claude Tag reply reminder is a hook supplied by the control plane, and settings that turn hooks off stop it too. Check for `disableAllHooks` in these places:

- `managed-settings.json`
- the runner user's `~/.claude/settings.json`
- the repository's `.claude/settings.json` or `.claude/settings.local.json`

In managed settings, also check for `allowManagedHooksOnly` and for a `strictPluginOnlyCustomization` that covers hooks. The hook's other requirements are Claude Code v2.1.229 or later and a working `python3` in the runner image. Self-hosted environments are in public beta on Team and Enterprise plans.